A curriculum reviewer has seen answer keys that disagree with their own problems, and closing questions that need more steps than the lesson taught. Before approving Claude-drafted math lessons, he asks what the instructions say about checking.

The `k12-lesson-plan-creation` skill, published in Anthropic's k12-teacher-skills repository, tells Claude to verify the math exit ticket and every answer key by working the problem. Two things are checked. First, the stated answer must be the one the problem actually produces. Second, the operation count must match the standard. The skill's own example is that a one-step-equation lesson exits on a one-step equation. That limit applies alongside the skill's rule that the exit ticket be the standard's structurally hardest case, so a one-step lesson does not close on a two-step item.